**Message threads are not a cost or caching feature**

Message threads (beta, Claude Messages API) keep a conversation on the server briefly so that follow-up requests contain only new messages. They leave pricing as it is and leave rate limits as they are. They also cache nothing on the developer's behalf: prompt caching still depends on cache breakpoints, which the developer chooses just as for a request with no `thread` field. Some of the prompt caching limits do differ when a thread is in use.